**I've sat through plenty of AI trainings that left me with nothing but slides. Does the scientists' course on Claude Academy have me make anything I can keep using?**

Yes. In AI Fluency for Scientists (beta), you build three things. The first is a workspace where Claude already knows your research, so you stop explaining it each time. The second is an agent that finds the new papers in your field and reports to you every week. The third is a benchmark of five tasks that shows whether a new model is better at your work. Most of the course's 40 lessons are hands-on exercises in Claude, each taking 2 to 7 minutes.